**We refresh Claude's 5-minute prompt cache with small background requests. If a couple of them fail, is the damage noticeable?**

It can be large. A keep-alive request that times out leaves the entry unrefreshed, so the 5-minute cache can expire before the next turn. Anthropic saw this in one Claude Sonnet 5.5 run of its 20-issue triage job on the Claude API, with a 6-minute pause before every turn. Only 2 of the session's 39 keep-alive requests timed out, and the cache expired ahead of those two turns. That session wrote 214,000 tokens to the cache, where the other two runs wrote 80,000 to 85,000. Its cost came out 38% higher than the session in the same run that used the 1-hour cache setting.